Operators of a bike-share log viewer see only the word "blocked" whenever a shell command from Claude is refused, and they want the reason. Anthropic's Python example validator for the Claude API's bash tool (`bash_20250124`) supplies one, because it returns a verdict and an explanation as a tuple:

```python
import shlex

ALLOWED_COMMANDS = {"ls", "cat", "echo", "pwd", "grep", "find", "wc", "head", "tail"}
SHELL_OPERATORS = {"&&", "||", "|", ";", "&", ">", "<", ">>"}


def validate_command(command):
    try:
        tokens = shlex.split(command)
    except ValueError:
        return False, "Could not parse command"

    if not tokens:
        return False, "Empty command"

    executable = tokens[0]
    if executable not in ALLOWED_COMMANDS:
        return False, f"Command '{executable}' is not in the allowlist"

    for token in tokens[1:]:
        if token in SHELL_OPERATORS or token.startswith(("$", "`")):
            return False, f"Shell operator '{token}' is not allowed"

    return True, None
```

A refusal pairs `False` with one of four messages, covering unparsable input, an empty command, an unlisted executable and a shell operator. Acceptance is `(True, None)`. That result is no proof of safety: the function catches only obvious mistakes, and the real control is running the session in a container or virtual machine.